A data engineer plans to query the results of a contract review and needs the layout of the database. He is also curious where the rule lives that keeps made-up quotes out.

One file answers both questions. In Anthropic's experimental Claude for Healthcare plugin, the Contract Reasoning server keeps `schema.sql` in `servers/documents/`, and it defines the tables, views and triggers of the local SQLite database.

Citations, the quotes that back each finding, are verified against `documents.content` at insert time. Schema triggers perform the check for exact citations, so a fabricated verbatim quote structurally cannot exist, and citations are immutable after insert. The narrow exception is `judged` citations for non-contiguous evidence like table cells, which are model-attested with a recorded audit reference. When he queries, `citations.kind` tells him which kind he is looking at.